**Extended thinking response structure on Amazon Bedrock**

Extended thinking, the Claude feature that lets the model reason before answering, changes the shape of a response on Amazon Bedrock. Instead of one part, the response contains two. The reasoning content part carries Claude's internal thinking process, and the text part carries the final response. For a request such as "Write a short guide on recursion", Claude returns its reasoning first and then the guide itself. Current models such as Claude Opus 5 and Claude Sonnet 5 omit the reasoning text unless `display` is set to `summarized`.